**I was planning to copy Zoom Events paths out of the Zoom plugin's examples folder and use one broad scope for everything. Any problem with that?**

Both parts go against the guidance in the Events reference of the partner-built Zoom plugin, found in Anthropic's knowledge-work-plugins repository. On scopes, the reference notes that scope names are defined per operation and frequently use granular names, so you should check the Zoom API Hub page for each operation to find the exact scopes before you implement it.

On paths, the reference file `skills/rest-api/references/events.md` is the place meant for endpoint discovery and inventory. The `../examples/` folder is there for orchestration patterns, and the reference says not to treat it as the canonical source of path names.